Section 6, titled "Support and Warranties," of the Individual Contributor License Agreement v2.2 for Anthropic's Claude for Financial Advisors project addresses whether contributors must support what they submit. It says they are not expected to support their Contributions, except to the extent they want to. A Contribution, in this agreement, is an original work of authorship, including modifications or additions to an existing work, intentionally submitted to Anthropic, PBC for inclusion in, or documentation of, its products. A contributor may provide support for free, for a fee, or not at all.